**Cancelling Claude on an iPhone, with or without the app**

To free up storage before a trip, Felix deleted several apps from his iPhone, including Claude. He then remembered that he had subscribed to Claude Ultra through that app and still needs to stop the renewal.

A Pro, Max, or Ultra plan bought through Claude for iOS is handled directly on the iOS device, and there are two routes. With the app installed, open the side menu, tap the gear or your initials at the bottom, tap "Billing," select "Manage subscription," and follow the prompts for cancellation. With the app already removed, as in Felix's case, Apple's App Store resource titled "If you want to cancel a subscription from Apple" has instructions to unsubscribe. Either way, he should finish at least 24 hours before his next billing date to avoid being charged again.